The speed-to-lead skill in Anthropic's Small Business plugin keeps its lead criteria current through the owner's overrides. When the owner overrides how an inquiry was sorted, Claude is told to record why, as in the skill's example entry:

```
Updated: 2026-08-09 — residential emergency now qualified, not out of scope.
         Ray: "they turn into commercial referrals more than I thought."
```

An override that happens twice counts as a criteria change, not an exception, and the skill says to update the criteria file at that point.